**Q: I have $0.20 per million down as the cache read price for Sonnet. Does that apply to Claude Sonnet 5.5?**

No, a cache read on Claude Sonnet 5.5 lists at $0.10 USD per million tokens. The $0.20 USD figure is the one Anthropic used for Claude Sonnet 5, and the price of reading from the prompt cache varies by model. The other Claude Sonnet 5.5 list prices per million tokens are $2 USD for input, $2.50 USD for a write to the 5-minute cache, $4 USD for a write to the 1-hour cache, and $10 USD for output. Give each model version its own row in your cost model.